At startup, a game studio's chat moderation worker copies an identity token from disk into an environment variable. The hosting platform replaces the file periodically, so the copy goes stale and the developer restarts the worker on a schedule.

The Anthropic SDK can follow the rotation itself. In Workload Identity Federation (WIF), the SDK exchanges the identity provider's JWT for a short-lived Claude API token, and it accepts that JWT in two ways. `ANTHROPIC_IDENTITY_TOKEN_FILE` holds a filesystem path, and the SDK rereads the file on every exchange, so projected tokens that rotate on disk are always current. `ANTHROPIC_IDENTITY_TOKEN` holds the literal JWT string and suits platforms that inject the token as an environment variable rather than a file.

Since this platform writes a file, the developer drops the copying step and points at it:

```bash
unset ANTHROPIC_IDENTITY_TOKEN
export ANTHROPIC_IDENTITY_TOKEN_FILE="/var/run/secrets/anthropic.com/token"
```